Film subtitles are the business of a small localization studio, whose pipeline lets editors toggle between Claude Opus 5.6 and Claude Sonnet 5.6. The developer has sketched two code paths, each with its own size check and its own slot for a dated model string.

One path is enough for both matters. Claude Opus 5.6 (`claude-opus-5-6`) and Claude Sonnet 5.6 (`claude-sonnet-5-6`) are both Active, and they share a 1M-token context window and a 128K-token max output, so a script that fits one fits the other by those limits. Neither has a separate full ID, which leaves nothing to put in the dated slot; the alias is the ID to send. The Models API returns the live numbers, shown here with the Python SDK:

```python
for alias in ("claude-opus-5-6", "claude-sonnet-5-6"):
    m = client.models.retrieve(alias)
    print(m.display_name, m.max_input_tokens, m.max_tokens)
```